While debugging a Claude API call from Java, a developer may want to see the HTTP response itself and still work with the typed result afterward. The Anthropic Java SDK allows both:

```java
AnthropicClient client = AnthropicOkHttpClient.fromEnv();

MessageCreateParams params = MessageCreateParams.builder()
    .maxTokens(1024L)
    .addUserMessage("Hello, Claude")
    .model(Model.CLAUDE_OPUS_5_6)
    .build();

HttpResponseFor<Message> message = client.messages().withRawResponse().create(params);
System.out.println(message.statusCode());
Headers headers = message.headers();
Message parsedMessage = message.parse();
```

Status code, headers and raw body become reachable through one prefix, which any HTTP method call accepts: `withRawResponse()`.